**Checking capabilities before an MCP server asks for input**

A client that never declared `elicitation` support must not be sent an `elicitation/create` request. That case illustrates a general rule in the MCP 2026-07-28 specification: the capabilities a client declares determine which kinds of input a server is allowed to request from it, and undeclared kinds are prohibited. The rule governs the contents of the `inputRequests` field, which a server fills when it answers with an `InputRequiredResult` in the Multi Round-Trip Requests (MRTR) pattern.